**Is the bedrock-runtime list for background compaction just the Amazon Bedrock list plus extras? I've been treating it as a superset.**

Nearly, but one model breaks that assumption. For background compaction (beta, `compact-2026-09-04`), which summarizes a conversation while it keeps running, Claude Mythos 5 appears on Amazon Bedrock and not on Amazon Bedrock (bedrock-runtime). In the other direction, six models appear on bedrock-runtime only: Claude Fable 5.2, Claude Mythos 5.2, Claude Opus 5.6, Claude Opus 4.6, Claude Sonnet 5.6 and Claude Sonnet 4.6. Neither list contains the other, so check your model against the offering you call. On bedrock-runtime, the feature goes through the InvokeModel API with the beta in the request body.